**`vault_ids` in a deployment file**

`vault_ids` on a Managed Agents deployment file, synced by the Anthropic CLI's `ant apply`, takes `vlt_...` IDs and not file paths. Apply the vault first, then copy its ID from `claude-lock.json`, where applied resource IDs are recorded, into the deployment:

```yaml
agent: ../agents/summarizer.md
vault_ids: [vlt_...]
```

Here `vlt_...` is a placeholder for the real ID.